A feedback app that spans five roles and covers the full software lifecycle is what the presenters of one Code w/ Claude 2026 session say they will build. Attendees get a chance to try the result, since the description states that the finished app can be tested when the session ends. This plan belongs to the session titled "Building with Claude on Google Cloud".